Salesforce in Claude, the Salesforce-built plugin that brings Salesforce data and workflows into Claude, is available in beta on all paid Claude plans. A paid plan alone does not unlock it. The organization also has to be approved by Salesforce through its beta sign-up, so Salesforce decides which organizations get access during the beta.